`tab_opened` is a state change type in the `state_changes` array of a `browser_state` block in the Claude API's beta Messages endpoint. It records a tab that a browser toolset member call opened and that is still open when the call ends. Besides `type`, it carries only `tab_id`; the same `tab_id` must be in the block's `tabs` inventory, whose entry holds the `title` and `url`. A tab opened during a failed call gets no deferred `tab_opened` and simply appears in the next result's `tabs`.

```json
{"type": "tab_opened", "tab_id": "tab-2"}
```